A sailing app's weather-briefing agent uses command-line tools that go out to the network. Its self-hosted Claude Managed Agents server runs an egress gateway, and the developer has begun hand-editing settings in her custom sandbox image to steer those tools toward it. The release archive already includes the piece that does this job.

`image-build/with-egress.sh`, copied to `/usr/local/bin/cma-with-egress` and made executable, points a session's tools at the egress gateway when the server runs one. It has to run before the worker, the process that executes the tools, and there are two ways to arrange that. One is to put it ahead of the worker's command, where `...` stands for the worker's arguments:

```bash
cma-with-egress cma-with-repositories ant beta:worker run ...
```

The other is to have the image run the archive's `kubernetes/sandbox/worker.sh`, which starts the worker with that same prefix.